Marta maintains an open-source charting library and wants a co-maintainer to look at her half-finished work from his phone. Last time he picked a similarly named repository and the wrong line of development.

Two parameters in a `https://claude.ai/code/new` link settle both choices on the Claude mobile app's new Claude Code session page. `repo` selects a GitHub repository, written as `owner/name`. `branch` selects a branch of that repository, and it requires `repo`, so the two go together:

```text
https://claude.ai/code/new?repo=marta/chartkit&branch=axis-labels
```

Marta can use `repo` alone when the branch doesn't matter, but she can't send `branch` alone. She also checks that he has the app installed, because without it the link opens in the browser, where `branch` is ignored.